A mobile developer has been told her app's libraries are "the easy kind" and wants to know whether she owes anything at all. The `oss-review` skill in the ip-legal plugin of Anthropic's claude-for-legal repository separates two low-burden groups.

Permissive licenses, with examples MIT, BSD-2-Clause, BSD-3-Clause, Apache-2.0, ISC, Zlib and Unlicense, still carry duties: give attribution and preserve the license text. Apache-2.0 adds a patent grant and a NOTICE requirement. Public domain dedications, with examples CC0, Unlicense and WTFPL, typically carry no obligations, but the skill cautions that some are contested in jurisdictions that don't recognize dedication to the public domain. Unlicense appears in both lists.

So for her MIT and BSD libraries she keeps the license text and credits the authors, and for an Apache-2.0 library she also meets the NOTICE requirement.